**OpenAI SDK compatibility and Apple Foundation Models**

OpenAI SDK compatibility is a compatibility layer that lets a developer call the Claude API with the OpenAI SDK. It is meant for testing and comparing models. Apple Foundation Models is a Swift package that makes Claude available as a language model in Apple's Foundation Models framework. Both are Messages API features on Claude Platform.